**Three plugins, three levels of insistence**

A university lab manager, Dr. Okafor, has three plugins for the lab's Macs running Claude Desktop on 3P. One is optional, one should be there by default but removable, and one must always be present. All three sit in `/Library/Application Support/Claude/org-plugins/`, the system-wide folder from which Claude Desktop on macOS loads organization plugins.

Each plugin's manifest, `.claude-plugin/plugin.json`, accepts an `installationPreference` field with three possible values, and they map onto his three cases:

* `"available"`, the default, suits the optional plugin: users install it themselves.
* `"auto_install"` suits the removable one: it installs automatically and stays uninstalled if a user uninstalls it.
* `"required"` suits the mandatory one: it installs automatically, **Uninstall** is hidden, and a removed copy reinstalls at the next sync.

A sync happens when Claude Desktop launches or a session starts, and that is when an edited value takes effect.